Hook input in Claude Code arrives as JSON on the hook command's stdin. A `PreToolUse` validation script for the Bash tool reads that JSON and pulls the command being executed out of `.tool_input.command` with `jq`. The `db-reader` subagent's `validate-readonly-query.sh` does it this way:

```bash
INPUT=$(cat)
COMMAND=$(echo "$INPUT" | jq -er '.tool_input.command // ""') || { echo "Blocked: can't read hook input" >&2; exit 2; }
```

After these lines, `COMMAND` holds the shell command that the script goes on to check.